# Troubleshooting: build errors on beta calls in the Anthropic Go SDK

These entries cover calls under `client.Beta` in anthropic-sdk-go that fail to compile because the code guesses at a signature or a method name.

**`client.Beta.Organization.Get` rejects its arguments.** The usual cause is passing an organization ID or a params struct. The method accepts a context and nothing more. It calls GET /v1/organizations/me, a path with no ID placeholder, and returns `(*anthropic.BetaOrganization, error)`.

```go
org, err := client.Beta.Organization.Get(ctx)
```

**A user profile's Google data controls cannot be found on `client.Beta.UserProfiles`.** The methods sit three levels further down, at `Providers.Google.DataControls`, and they are keyed by the user profile ID. `Get` takes `anthropic.BetaUserProfileProviderGoogleDataControlGetParams` and calls GET /v1/user_profiles/{user_profile_id}/providers/google/data_controls. `Update` takes `anthropic.BetaUserProfileProviderGoogleDataControlUpdateParams` and sends a POST to the identical path. Watch the spelling: the service is the plural `DataControls`, the params types use the singular `DataControl`, and the value that both methods return with an error is `*anthropic.BetaGoogleManagedDataControls`.

```go
controls, err := client.Beta.UserProfiles.Providers.Google.DataControls.Get(ctx, userProfileID, getParams)
controls, err = client.Beta.UserProfiles.Providers.Google.DataControls.Update(ctx, userProfileID, updateParams)
```

**`client.Beta.Compliance.Review.Items.List` is undefined.** Compliance review items, represented by `anthropic.BetaComplianceReviewItem`, can only be fetched by ID. The single method is `Get`, which takes an `itemID` and `anthropic.BetaComplianceReviewItemGetParams`, requests GET /v1/compliance/review/items/{item_id}, and returns `*anthropic.BetaComplianceReviewItem`.

```go
item, err := client.Beta.Compliance.Review.Items.Get(ctx, itemID, itemParams)
```